**Q: A memory in my Bedrock store changed and I'd like to trace who did it. Does the version tell me which session was responsible?**

Look at `created_by`. In the beta Claude API on Amazon Bedrock, a memory version is one entry in a memory's history, recording a single change and who made it. In Anthropic's example version, `created_by` has `type` set to `"session_actor"` and carries three IDs:

```json
"created_by": {
  "session_id": "sesn_011CZkZAtmR3yMPDzynEDxu7",
  "session_thread_id": "sthr_011CZkZVWa6oJjw1rgXZpnBt",
  "tool_use_id": "sevt_011CZkZHLu7fYzm1hXNPeRjv",
  "type": "session_actor"
}
```

Here `session_id` starts with `sesn_`, `session_thread_id` starts with `sthr_`, and `tool_use_id` starts with `sevt_`. This shape is the one shown for a `"session_actor"`, so read `type` before assuming that those three IDs are present.